**How to prepare for and pass the Teaching AI Fluency final quiz on Claude Academy**

Teaching AI Fluency, a Claude Academy course, ends with a final quiz. These steps cover what to review, how much time to set aside and what a passing score earns.

1. **Review the teaching material.** The quiz returns to three areas of the course. The first is how to teach the 4Ds. The second is the pair of loops named Delegation-Diligence and Description-Discernment. The third is the course's strategies for assessments and assignments. Give each area some review time, because the questions revisit all three.

2. **Set aside the time.** Claude Academy lists the course quiz at 9 minutes, so plan for a short sitting of about that length.

3. **Answer the questions.** There are 12 of them.

4. **Compare your score with the pass mark.** You pass with 80% or higher. A score of exactly 80% counts as a pass, and anything under 80% does not.

5. **Look for the completion badge.** Passing the quiz is what earns it. Once your score reaches 80% or higher, the Teaching AI Fluency completion badge is added to your account.

Reaching the quiz and passing it are separate milestones. A learner who has arrived at the final quiz has not yet earned the badge, which follows the passing score.